When a request archives a vault credential through the beta Claude API, it can carry three optional headers, and only one of them is typed as an array. That array holds `AnthropicBeta` values and is sent as `anthropic-beta`. The other two take a plain string each: `anthropic-version` and `anthropic-workspace-id`. This header list belongs to the Archive a Credential endpoint, which is reached with `POST /v1/vaults/{vault_id}/credentials/{credential_id}/archive`.